The sales reps at Daniel's company want to click a lead's number in their customer list and have the embedded phone start the call. Daniel, the team's only front-end engineer, needs to know what that click should send.

The partner-built Zoom plugin (anthropics/knowledge-work-plugins repository) answers this in the Smart Embed postMessage bridge example of its phone skill. To place a call through Zoom Phone Smart Embed, the host page posts a `zp-make-call` message to the phone iframe. Its `data` holds `number`, `callerId` and `autoDial: true`:

```javascript
const ZOOM_ORIGIN = 'https://applications.zoom.us';
const iframe = document.querySelector('#zoom-embeddable-phone-iframe');

function makeCall(number, callerId) {
  iframe?.contentWindow?.postMessage({
    type: 'zp-make-call',
    data: { number, callerId, autoDial: true },
  }, ZOOM_ORIGIN);
}
```

Daniel's click handler can call `makeCall` with the lead's number and a caller ID. A posted message does the job because Smart Embed's control flow is based on `window.postMessage`. The example advises calling APIs only after the iframe readiness callback.